The Consumers collection is a group of 28 articles in the Anthropic Privacy Center, which is hosted at privacy.claude.com. It applies to people who use Claude on the Free, Pro or Max plans. Among its subjects are data storage, model training, data export, account deletion, chat sharing, policy updates and legal requests. The collection's address is https://privacy.claude.com/en/collections/10663362-consumers.